**Q: So if a community project's README disagrees with the vendor's docs, Claude for Manufacturing flags the conflict rather than deciding who's right. Have I got that correct?**

Yes. The `custom-connector` skill tells Claude to report it as a contradiction, not to resolve it. The skill puts the vendor's and publisher's own documentation first. A technical specific, such as auth method, paging, endpoint names or rate limits, stays "unknown" when nothing official seen in the run states it. Two related rules apply: Claude is told never to give a link the run did not open, and to label every effort estimate "provisional" along with what it assumes.